**Client assertion: issuer, audience and delivery**

The client assertion accompanies requests to `auth.claude.com` in Linked billing, the Claude API beta for billing customers' organizations. The developer's identity provider issues it, and it has to be a JWT for the app's **Expected audience**. Samples accept it in one of two ways: substituted for the placeholder `YOUR_CLIENT_ASSERTION_JWT`, or read from the file that `CLIENT_ASSERTION_FILE` names. File-based samples read it anew for each request because the JWT rotates.